Before an experimental feature or a new model capability joins the standard API, Claude Platform already offers a way to use it. Take dynamic workflows, the Claude Managed Agents beta feature in which an agent writes a workflow (a program that runs many agents and merges their results) and starts runs of it. Using it calls for the value `managed-agents-2026-04-01`. That value is an example of the general early-access mechanism, which is known as a beta header.